A script that needs to know which model a Claude Code session just left, which one it moved to, and how many tokens the next request re-sends can read `from_model`, `to_model` and `context_tokens` from its hook input. After the change has happened, those values reach a `PostModelSwitch` hook (Claude Code v2.1.251 or later). The field set matches the one that `PreModelSwitch` hooks get before a switch, including `requested_model` and `source`. Parsing code can therefore serve both events and tell them apart through `hook_event_name`, which reads `"PostModelSwitch"` for the later event.